# How to create the Google Cloud OIDC provider for Claude Tag

These steps prepare a workload identity pool to accept Claude Tag's identity tokens. The steps in Claude's admin settings need an organization Owner or an admin with full Claude Tag management permission.

1. Check your Google Cloud organization policy. If it restricts which issuers workload identity pools may trust, allow `https://identity.anthropic.com/agents` first.
2. In the admin settings sidebar, under **Claude Tag**, open **Federated agent access** (claude.ai/admin-settings/claude-tag/federated-cloud-access) and go to **Cloud roles**.
3. Click **Connect a Google Cloud identity**. From the **Set the workload identity provider to accept these values** card, copy the **Issuer** and **Subject prefix** rows. Skip **JWKS URL**, because Google reads the keys from the issuer.
4. Click **Cancel**. You connect the identity only after Google Cloud is set up.
5. In Google Cloud, create the pool and an OpenID Connect (OIDC) provider in it with these settings.

| Setting | Value |
| :- | :- |
| Issuer URL | `https://identity.anthropic.com/agents` |
| Attribute mapping | `google.subject` = `assertion.sub` |
| Allowed audiences | Google's default |
| Attribute condition | A check on `assertion.sub` |

The default audience is the provider's own resource name, which Google accepts with or without a leading `https:`. Claude sends that name exactly as you enter it in Claude's admin settings. If you pin allowed audiences instead of keeping the default, the pinned value must use that same spelling.

For the attribute condition, the expression that decides which tokens the pool accepts, the card's **Attribute condition** row holds the prefix form, which admits every agent in your organization. That form is the minimum. Without a condition, other organizations' agents can authenticate to the pool.